**Vague prompts in Claude Code**

A vague prompt in Claude Code is an open request that names no symptom and no finish line, for example:

```text
what would you improve in this file?
```

This style is completely fine when the goal is exploring and not fixing something specific. The trade-off is that you correct Claude a bit more as the work goes on. For a defined fix, a prompt that names the file, the symptom and what "fixed" looks like usually saves those corrections.